# Worked Example: Showing Release MS-12 with testdino-releases

The testdino-releases skill belongs to the TestDino plugin in the anthropics/claude-plugins-community GitHub repository. It lists four examples of good requests: listing releases in a project, showing details for a release such as MS-12, creating a sprint or iteration release, and updating release dates or status. This example follows the second of those requests through the skill's preferred flow.

A developer opens a new chat in an agent that has the hosted TestDino MCP server in its config:

```json
{
  "mcpServers": {
    "testdino": {
      "url": "https://mcp.testdino.com"
    }
  }
}
```

The developer types:

```text
show details for release MS-12
```

**Step 1: find the project.** Nothing in the chat has established the `projectId`, the identifier of the TestDino project. The skill's flow begins with exactly this case: when `projectId` is not known, it tells Claude to call the TestDino `health` tool. Had the `projectId` already been known, the condition for this call would not apply.

**Step 2: read the identifier.** The developer supplied `MS-12`, which is a counter-style ID. The `releaseId` parameter of the TestDino release tools takes either a counter-style ID of this kind or the release's internal ID, so `MS-12` can be passed as it was typed.

**Step 3: fetch the release.** Because the developer has named one specific release and wants its details, the request matches `get_release`, called with `MS-12` as the `releaseId`.